**Printing before-and-after sizes for a compacted chat**

Seeing how far threshold compaction, the Claude API's beta automatic summarization, has shrunk a chat requires a current figure and an original one. A single request in the Anthropic Python SDK supplies the pair without triggering another summary. Pass the model, the messages, the compaction beta and the edit to `client.beta.messages.count_tokens`, then read `input_tokens` for current tokens and `context_management.original_input_tokens` for original tokens.

```python
count_response = client.beta.messages.count_tokens(
    betas=["compact-2026-01-12"],
    model="claude-opus-5-6",
    messages=messages,
    context_management={"edits": [{"type": "compact_20260112"}]},
)
print(f"Current tokens: {count_response.input_tokens}")
print(f"Original tokens: {count_response.context_management.original_input_tokens}")
```